Four of five classic failures of collective action have been observed in Anthropic's own systems, by Anthropic's account. The underlying problem is that sensible behavior by every individual AI agent does not rule out a failure of the whole group. For possible remedies, Anthropic looked to the history of "multi-human systems" and tested potential mitigations taken from it. This work is presented in the piece titled "The political economy of multi-agent governance."